**No key matches my Sign in with Claude ID token's `kid`**

*My verifier loaded Anthropic's keys once at startup. Now a token has arrived whose key ID isn't in my set. Reject it straight away?*

Fetch the keys again first. The signing keys for Sign in with Claude (beta) rotate, so the set you loaded earlier may be out of date. When none of your keys matches both the `kid` (the key that signed the token) and the `alg` (the algorithm) in the ID token's header, request the keys again from the `jwks_uri` in the discovery document and repeat the lookup. If a key now matches, verify the signature with it. If there is still no match after the refetch, reject the ID token.